**Claude Code says "Request too large (max 32MB)". Isn't that just another way of saying my context window is full?**

No, these are two separate limits. The context window caps how many tokens the model can take. `Request too large (max 32MB)` is about the raw request body, which went over the API's 32MB limit before tokenization, that is, before the content was converted to tokens at all.

The usual causes are large pasted content, tool results, or attachments in the conversation. Running `/compact` in Claude Code drops accumulated images and attachments, unless the message says `compacting cannot make it fit`. In that case, press Esc twice to step back past the turn that added the large content, or run `/clear`.